**Intercepting searches on native builds (Claude Agent SDK, TypeScript)**

A host that intercepts searches through the `canUseTool` permission callback or through hooks should know about a default that changed in release 0.3.162 of the Claude Agent SDK for TypeScript. Sessions on native builds switched to fast embedded `find`/`grep` in Bash, as the interactive CLI does, instead of always registering dedicated search tools. To retain those tools, reference them in `allowedTools` or name them in the `tools` option. They are called Grep and Glob.

```ts
tools: ['Grep', 'Glob']
```